Handing work from one agent to another costs a round-trip plus a fresh briefing for the agent that receives it, and that price is paid on every handoff. When the job is small and done in one step, the overhead makes delegation a bad match. For this reason, small single-step tasks are the poor-fit case for multiagent sessions, the beta Claude Managed Agents feature in which a coordinator delegates to subagents.